Mei inherited an automation script from a contractor who has left her nonprofit. The script attached a Bundle to a Slack channel but threw the response away, and now she has no identifier with which to look that attachment up.

In the beta Claude Tag API, part of the Claude API, the attachment is a Bundle Target: one Bundle attached to one Slack channel or workspace. Get Bundle Target (`GET /v1/organizations/claude_tag/bundles/{bundle_id}/targets/{target_id}`) needs its identifier, which starts with `btgt_`, as `target_id`.

Two endpoints return that identifier. Attach Bundle returns it, so Mei can change the script to save the value for future attachments. List Bundle Targets returns it too, which lets her recover the one that was discarded. The Slack channel's or workspace's own identifier is no substitute, because `target_id` is never that value.